**Our `deploy` skill is synced from claude.ai, but when Claude Desktop is involved it arrives in the session as a plugin. Does my Claude Code deny rule have to be written twice?**

One rule is enough, and either form works. A deny rule that names the synced skill, `Skill(anthropic-skills:deploy)`, also blocks the same skill when Claude Desktop delivers it to a session as a plugin. The reverse holds too: a deny rule written in the plugin form, `Skill(deploy:deploy)`, also blocks the synced skill. This wider reach belongs to deny rules. Claude Code matches allow rules more narrowly, against the skill's own name and the name in Claude's invocation.